**How good must a faster configuration be?**

A candidate setup makes a Claude API app respond sooner, and someone must decide whether its eval quality is acceptable. Hill-climbing, the loop of changing the app and rerunning a fixed eval, normally asks whether quality stayed "within noise of baseline". For a latency goal that test is used only if the user named no threshold. If the user did name one for the latency work, that quality bar decides. The latency work's other rules carry over too, namely its set-aside tasks and its final re-run.